The `# yaml-language-server: $schema=...` comment in an `ant apply` YAML file (`ant` CLI 1.30.0 or later) points the YAML language server at a schema for that Claude API resource kind. An environment file can start with:

```yaml
# yaml-language-server: $schema=https://platform.claude.com/schemas/ant/beta/environment.json
name: review-env
```

A memory store file uses the same URL with `memory_store.json` in place of `environment.json`.